Interfaces, zones, the routing table, the ARP table, VLANs, DHCP leases and the DNS proxy are matched by the tools `get_interfaces`, `get_zones`, `get_routing_table`, `get_arp_table`, `get_vlans`, `get_dhcp_leases` and `get_dns_proxy`. Static routes have three tools of their own: `get_static_routes`, `add_static_route` and `delete_static_route`. These ten names come from the Claude marketplace listing for PanOS MCP, a plugin that controls Palo Alto Networks PA-Series firewalls and Panorama with AI.